Does frequent consulting leave less room for delegation in Claude Managed Agents (beta)? It doesn't. A session is limited to 25 child threads, and asking the advisor model for guidance does start a new thread under the primary thread, but that thread uses no child-thread slot. Capacity planning for child threads can ignore consultations, although their tokens are still billed at the advisor model's rates. The exempt threads are advisor threads, which don't occur on Amazon Bedrock, where advisor models aren't offered.